"Format this data" is the first sample prompt a sales analyst jots down to test when her spreadsheet skill activates. Anthropic's skill-creator skill (claude-plugins-official repository on GitHub) lists that exact prompt as a bad example, along with "Create a chart".

Skill-creator wants trigger eval queries, the prompts that test whether a skill gets invoked, to be realistic requests a Claude Code or Claude.ai user would actually type. They should be concrete, with file paths, job context, column names and values, company names, URLs and a little backstory. Lengths should vary, lowercase, abbreviations, typos or casual speech are allowed, and edge cases matter more than clear-cut ones. Its good example begins:

```
ok so my boss just sent me this xlsx file (its in my downloads, called something like 'Q4 sales final FINAL v2.xlsx') and she wants me to add a column that shows the profit margin as a percentage.
```